Plugin versions stored before August 2026 report a null version string in the Claude Plugins API, because claude.ai only began recording it then. Repository-synchronized plugins differ in another way: the version string reported may come from the plugin's entry in `marketplace.json` rather than from the manifest's `version`. Both behaviors belong to `manifest_version` on the `PluginVersion` object. They matter to Claude Enterprise organizations; Claude Platform (Claude Console) organizations and organizations with HIPAA readiness enabled cannot use this API.